Twelve-hour workdays and burnout follow when teachers spend half their time on paperwork instead of instruction, which is what many teachers report, according to ClassDojo's Brendan Kereiakes. The activities taking the most time, as ClassDojo identified them, were planning lessons, developing behavior interventions, and writing both internal communications and communications to parents. Kereiakes, who gave this account in Anthropic's case study of ClassDojo, is the company's Product Lead for Core, Growth & Teacher AI.